Dev, a platform engineer, granted a shared design-system repository to a Slack channel and assumed Claude could only look at it. Claude then opened a pull request. That is the default in Claude Tag: a GitHub repository starts at **Read and write** the first time it is granted.

Changing the level takes an Owner or a Claude Tag admin, who sets it in **Organization settings > Claude Tag** (claude.ai/admin-settings/claude-tag) under **Claude's access**. The other level is **Read-only**, under which Claude in a channel can clone and read but can't push, open pull requests, or comment.

Dev should first check how the repository was granted, because two cases have no choice of level. The **Every repository in** option, which covers a whole GitHub account, is always **Read and write**. So are repositories on a registered GitHub Enterprise host.